**Giving custom roles SSH access after leaving the Claude Science app**

Carrying over the organization's SSH setting isn't the whole job when custom roles are in use. If the organization had the standalone Claude Science app turned on, an admin has to go through each role whose members need SSH in Claude, whether or not that role had access to the app before. On each of those roles, the option to switch on is **Connect to SSH hosts**.